# Questions and answers: design choices in the TRES-to-DeBank validation skill

These answers concern `tres-asset-balance-validation`, the skill in the TRES Finance plugin for Claude Code that validates EVM wallet balances against DeBank.

**Why is the wallet address passed with `--data-urlencode` instead of written into the URL?**
Combining `--data-urlencode` with `-G` means the shell never interpolates the address into the URL string. The skill's token balance call looks like this:

```bash
curl -s -G \
  -H "AccessKey: ${user_config.DEBANK_API_KEY}" \
  --data-urlencode "id=$WALLET_ADDR" \
  "https://pro-openapi.debank.com/v1/user/all_token_list"
```

**How does the skill avoid being rate limited?**
It waits 0.3s between wallet requests, a delay intended to prevent 429 errors from DeBank.

**Why might a token that DeBank returns be absent from the report?**
One cause is the fiat-value filter. Any token with `price < 0.01` is thrown out and excluded from all matching, display and reporting.

**How is a native token matched, given that it has no contract?**
The skill uses two conditions together. The TRES `asset.symbol` must match case-insensitively, and the DeBank `chain` value must correspond to the TRES platform for that balance row. This handles the common case of a wallet holding ETH on Ethereum and also on Arbitrum, since each TRES row finds its own DeBank per-chain entry.

**What happens when no chain entry fits?**
Symbol-only matching takes over as the last resort. It is used when a TRES native token balance cannot be tied to any specific DeBank chain entry, as in edge cases where one of the two services uses a different chain label.